**Checking what the client can answer before asking**

Noor's MCP (Model Context Protocol) server generates invoices and likes to show a small form when a customer name is missing. A colleague connects through an unattended batch script that never announced it could show forms.

Under Multi Round-Trip Requests in the MCP 2026-07-28 specification, a server asks for more input by returning an `InputRequiredResult` with an `inputRequests` map. The server MUST NOT send `inputRequests` that the client has not declared support for in its capabilities. If a client does not declare `elicitation`, the server MUST NOT include any `elicitation/create` request in that map.

Client capabilities are carried in the request's `_meta` metadata under `io.modelcontextprotocol/clientCapabilities`. Noor's handler checks them before building `inputRequests`, sends the form to clients that declare `elicitation`, and leaves it out for the batch script.